The code execution container, where Agent Skills run when you use them through the Claude Messages API, is an isolated environment. By default, a request gets a fresh container. The exception is a request that specifies the ID of an existing container, in which case a new one is not created.